A platform engineer at a logistics company has two tasks on her board. She must put limits on who can use Claude Code and how much they spend, and she must give her director evidence strong enough to justify renewing the budget. The on-demand webinar "How to control costs and show ROI for Claude Code on Google Cloud" handles these in sequence. First, the presenters configure the Claude apps gateway on Google Cloud to govern spend and access. Then they show how to turn the data that the gateway produces into a business case that, in the webinar's words, "holds up under scrutiny." The two tasks are linked because the component that applies the controls also supplies the data for the argument about value.